An investment team testing a case like "exit at 9x in year four" or "gross margin down 200 basis points and the buyback halves" can verify the arithmetic one cell at a time and spend its discussion on whether the assumptions hold up. That is possible because Claude adjusts the drivers in the analyst's own Excel model and reports exactly which cells were altered. This use case, running what-if scenarios in the analyst's model, appears in Anthropic's guide "The AI Investment Firm."